Writing setup notes for a small team, a technical writer needs to explain how to rebuild a Zoom sample from scratch, and how the command changes with the terminal each person uses.

The Zoom plugin's build-errors guide for the Zoom Windows SDK, in Anthropic's knowledge-work-plugins repository, covers both cases for MSBuild. In git bash, adding `//t:Rebuild` performs a clean rebuild. Switches there take a double slash because git bash reads a single `/p` as a path, while the `.vcxproj` project path can use either forward slashes or backslashes. From cmd.exe or PowerShell, normal Windows paths and single-slash switches apply, as in the guide's example:

```cmd
"C:\Program Files (x86)\Microsoft Visual Studio\2022\BuildTools\MSBuild\Current\Bin\MSBuild.exe" ^
  ZoomSDKSample.vcxproj /p:Configuration=Release /p:Platform=x64
```